**Does multiagent orchestration fall under zero data retention or HIPAA? And do transcripts go away when a session finishes?**

In general it falls under neither. Multiagent orchestration in Claude Managed Agents (beta) is not eligible for zero data retention (ZDR), with one exception: self-hosted Managed Agents under Legacy ZDR. It isn't eligible for HIPAA either, and that status covers every Managed Agents sub-feature. Transcripts don't disappear when the work ends. A session is a stateful resource, and its transcript stays stored until you delete it. These data handling terms apply to three endpoints: `/v1/agents`, `/v1/sessions`, and `/v1/environments`.